**I've set up Claude Duet and I'm staring at an empty thread. What should I ask for first?**

Three openers work well in Claude Duet (research preview). One is a small task already on today's list, such as "Clear out anything in my inbox that I don't need to read." That lets you see how it works in your apps before you give it more.

Another is your whole to-do list in one message, typed or spoken aloud, in any order. Claude Duet can answer the quick questions right away and turn the rest into tasks.

The third is to ask, "What could you take on for me this week?" It suggests tasks drawn from your own email and calendar, and you choose which ones to keep.